The SWE-bench Pro subset that Anthropic uses to compare Claude models is priced as a customer is billed, and its scores cannot be compared with the public leaderboard. Four results on it, by model and effort level:

| Model | Effort | Solved | Per solved task |
| --- | --- | --- | --- |
| Claude Sonnet 5.5 | `high` (default) | 87.6% | $0.11 USD |
| Claude Opus 5.5 | `low` | 87.4% | $0.12 USD |
| Claude Opus 5.5 | `medium` (default) | 92.8% | $0.22 USD |
| Claude Fable 5.1 | `high` (default) | 92.3% (a single run) | $1.19 USD |